**Permanent approvals for lookups, not for changes**

At a property management company, staff permanently approved tools that edit tenant work orders. Ahmed, the administrator, wants those approvals ended while standing approvals for lookups stay.

In Claude Desktop on 3P, he sets `mcpWriteToolsAlwaysAllowEnabled` to `false`, which requires Claude Desktop 19.9903.0 or later. In the Claude tab, this ends standing approvals only for MCP tools that their server doesn't mark as read-only. Users can still approve such a tool for the rest of a task.

The key doesn't cover the runs of scheduled tasks, a tool that the server's `toolPolicy` sets to `"allow"`, or local Code sessions. One exception starts with version 20.12914.0, where it also covers the built-in Microsoft 365 connector's write tools in local Code sessions. In Auto mode, the key adds no prompt, and the safety classifier still decides.